To tell Anthropic which Azure workload may call the Claude API, the federation rule needs the GUID found in the token's `oid` and `sub` claims. You won't find it in an app registration, because a managed identity, whether system-assigned or user-assigned, has just a service principal in Microsoft Entra ID. Open the Azure resource's **Identity** page instead; a user-assigned identity shows it on its own **Overview** page. The field to copy is labeled **Object (principal) ID**.